A neuroscience PhD candidate cannot tell whether her project is more likely to fail because the biology is wrong or because her method will not work, nor which choices she could change midway. The Problem Ideation Document from the Intuition Pumps skill, part of Anthropic's bio-research plugin, sorts both questions on its Critical Analysis page. Fixed parameters are what must stay constant in the project. Floating parameters are what can adapt, for instance when obstacles arise. Assumptions, the things that must be true for the project to work, go in two separate lists: biological assumptions and technical assumptions. Each carries a risk level from 1 to 5. With the lists kept apart, she can compare the risk ratings for the biology with those for the technique.